The `data-consolidate` skill in Anthropic's Claude for Manufacturing plugin joins a plant's scheduled exports and connector data into one working dataset, and it has two rules about the export folder. If an export is stale by weeks and nobody noticed, the skill tells Claude to make the freshness check loud and place it at the top of the output, never in a footnote. If the folder holds three months of daily files, Claude is told to offer the latest file or a date range, and never to read everything by default.